**`error.details.error_code` on the List Models endpoint**

`error.details.error_code` is the path in the response body where the Claude API's List Models endpoint (`GET /v1/models`) places its endpoint-specific error codes. The code sits inside `details`, which in turn sits inside `error`. For this endpoint, the specific values are `organization_on_hold` and `claude_code_key_creator_not_member`, both sent with HTTP status 400. The general HTTP errors that apply to any method can also be returned by this endpoint.